**Someone posted this in our on-call channel and I'm a bit nervous to tap it. Does it kick off a Claude Code run the moment I open it?**

```text
https://claude.ai/code/new?repo=acme/web-gateway&mode=plan&q=Find%20why%20the%20deploy%20failed
```

It takes you to the new-session page in the Claude mobile app with everything prepared for you to review and send. The `repo` value selects the GitHub repository `acme/web-gateway`, `mode=plan` switches on Plan mode (one of Claude Code's permission modes), and `q` puts "Find why the deploy failed" into the prompt box. Read it over, then send it yourself.

On a phone without the Claude app, the same link loads in the browser. The browser ignores `mode`, so the link won't select Plan mode for you there.